**We're auditing Claude Tag. Can I pull all the configured Slack channels for one workspace in a single query, or do I have to check them one by one?**

You can list them. In the Claude Tag API, which is in beta for organizations on a Claude Enterprise plan, `GET /slack_channels` returns every channel that's set up in a workspace when you pass `slack_workspace_id` and omit `slack_channel_id`:

```bash
curl \
  "https://api.anthropic.com/v1/organizations/claude_tag/slack_channels?slack_workspace_id=T01ABCD2EFG" \
  -H "x-api-key: $ANTHROPIC_API_KEY" \
  -H "anthropic-version: 2026-10-21" \
  -H "anthropic-beta: experimental-claude-tag-2026-10-21"
```

The workspace ID is Slack's own, starting with `T`. Lists return 20 items by default, so a larger workspace takes several calls: pass each response's `next_page` value as `page` until `next_page` is `null`. Adding `slack_channel_id` back narrows the request to a single channel.